Underscores or capitals? A TypeScript developer setting up a message thread (beta; the Claude Messages API briefly stores the conversation) needs both. Keys that are API request fields keep their underscores, so the token limit is `max_tokens` and the caching setting is `cache_control`. The option belonging to the SDK helper uses camelCase instead and is written `unsupportedRequestBehavior`. All are passed to `client.beta.messages.thread` in `@anthropic-ai/sdk` 1.2.0 or later, and each user turn is then awaited.

```typescript
import Anthropic from "@anthropic-ai/sdk";

const client = new Anthropic();
const thread = client.beta.messages.thread({
  model: "claude-opus-5-6",
  max_tokens: 16000, // snake_case
  cache_control: { type: "ephemeral" }, // snake_case
  system: "You are a cooking tutor.",
  unsupportedRequestBehavior: "continue_unthreaded", // camelCase
});

await thread.send({ role: "user", content: "I am making risotto." });
const reply = await thread.send({ role: "user", content: "Which rice works best?" });
```